Linked billing on the Claude Platform (beta), which lets a third-party platform's customers pay Anthropic directly for Claude API usage, gives the platform a usage view for each linked customer. The view covers request count, token usage and the models used. Platforms can read it in Console or retrieve it programmatically with the Usage and Cost Analytics API, which is in beta.